Version 0.43.0 of the Anthropic PHP SDK is the minimum for using the Claude Files API through `$client->files` without a beta header. The Files API is the part of Claude Platform that accepts file uploads for later use in messages, and it is out of beta. Release 0.43.0 and every later release meet the requirement, while earlier releases do not.